Suppose a Sign in with Claude integration creates accounts without anyone confirming the ID token's signature or comparing the callback's `state` and `iss`. That gap can open when a developer swaps out the library's own call for exchanging the authorization code and supplies a handwritten one. Some libraries stop running the Step 2 callback checks and the Step 4 token validation at that point, and NextAuth.js v4 is one of them. The remedy is to perform both sets of checks in application code. Signing in with Claude is a beta service, so its behavior can change.